**I advise a small firm with a founder, a few sales engineers and some consultants. What does the Send plugin for Claude suggest each of them would use it for?**

Send's Claude marketplace listing gives each role its own uses. Sales teams and sales engineers can deliver technical presentations that explain products or services to customers, prepare request for proposal (RFP) responses, write technical documentation for products, and quote prices, credit terms and bid specifications. For founders, it names communications materials, advertisements, presentations, public relations initiatives, offering documents and marketing materials. Consultants can document findings, prepare recommendations, create client presentations of plan details, and draw charts and graphs to illustrate technical reports. Send's part is publishing the HTML made in Claude as a sharable link.